Kenji is learning to build MCP (Model Context Protocol) servers by following a recorded walkthrough. The instructor clicks a button labelled "Run Tool", but Kenji's browser has no such button, and the layout on his screen doesn't match the recording either. He suspects a broken install.

The mismatch comes from versions. The MCP Inspector, the browser-based debugging tool that the Python MCP SDK includes, looks different in version 1 and version 2. A recording with "Run Tool" shows version 1. In version 2 the button that runs a selected tool is labelled "Execute Tool". On version 2, Kenji turns on the switch on his server's card to connect, opens the Tools tab, selects a tool, fills in its input fields, and clicks Execute Tool.